**Reading one local session's transcript with the Claude Compliance API**

To read what was said in a single local session, a caller of the Claude Compliance API sends a GET request with that session's ID placed in the path, in the position marked `local_session_id`. The default ordering runs from the oldest message to the newest. The endpoint that does this is named "Retrieve local session messages", and its method and path are:

```
GET /v1/compliance/apps/sessions/local/{local_session_id}/messages
```